Open at least two examples when verifying how conversations render in a full eval report from the claude-api skill. Tool calls and tool results belong on their own cards, user and assistant turns in distinct bubbles, and the system prompt in a card that collapses. Missing turns, a single undivided block of text, or a visible `{"type": "tool_use", ...}` in the Transcripts tab all trace back to one cause: the runner's trace writer is emitting the wrong format.